**A planning conversation about rebuilding a Claude service mid-contract**

Mira and Tomas run a contract-summary service on the Claude API. Their company holds a Priority Tier commitment, the legacy arrangement under which Anthropic prioritizes an organization's requests over all others.

"I want to rebuild the service on Managed Agents," Tomas said. "Do we keep the priority treatment?"

Mira told him they would not. "Service tiers aren't available on Managed Agents. Priority Tier works through the Messages API, so only the calls we make there can draw on it."

Tomas asked whether the existing Messages API calls needed a flag to get priority.

"None," she said. "Because we hold a commitment, those requests use Priority Tier by default. The commitment is the thing that's required, and Anthropic has stopped selling it. We can use ours through the contract end date."

He pulled up the contract. Next to the input and output tokens per minute, it listed a 6-month term and Claude Opus 4.6. "Could it have been nine months?"

"No. The durations are 1, 3, 6 and 12 months. Notice that it also names one specific model version."

"Which models support service tiers at all?"

Mira listed seven. "Four are Opus versions: Claude Opus 4.5, 4.6, 4.7 and 4.8. The others are Claude Sonnet 4.6, Claude Haiku 4.5 and Claude Fable 5. Being on that list means a model supports the feature on the Messages API. Our commitment still specifies Claude Opus 4.6."

They agreed to leave the customer-facing summaries on the Messages API with `claude-opus-4-6` until the term ended, and to contact Anthropic sales about guaranteed capacity after that.